In the Anthropic Go SDK (`github.com/anthropics/anthropic-sdk-go/v2`), `NewDocumentBlock` builds a document content block for a Claude API message. The function is generic, so it takes any document source type as its argument, whether the document is a PDF or plain text. The caller fills in the content field of the source struct, such as `Data` or `URL`, and the `MediaType` and `Type` fields are set automatically.

```go
block := anthropic.NewDocumentBlock(anthropic.URLPDFSourceParam{URL: "https://..."})
```